A trainer at a wealth firm has watched colleagues open new software, stare at an empty window and never come back. She is preparing the first Claude session for the pilot teams and wants to avoid a repeat. Anthropic's Claude adoption roadmap for financial firms calls this the cold-start problem and says it is real: someone who opens Claude Cowork and doesn't know what to do will close it.

Anthropic's tip is to have champions, the people on the pilot teams, use pre-configured plugins so they get value in the first session. Its example is a user who opens Claude Cowork and types:

```
/morning-briefing
```

If that person gets something useful in ninety seconds, Anthropic says, they return. She installs the pre-built plugins during the foundation phase, before the pilot, so each champion has something specific to try at once.